A revenue operations manager is happy for Claude to add new prospects to the team's CRM, but he does not want it changing or removing records that already exist. He needs to know whether he can allow one without the other.

With the Close MCP server, which connects Claude to Close CRM via the Model Context Protocol (MCP), he can. Writing data is optional, and the choice is made during setup. There are two levels. "Safe writes" cover actions such as creating a lead. "Full writes" cover actions such as editing or deleting. To get what he wants, the manager allows only safe writes when he sets up the connection. A colleague who does want Claude to edit or delete records in Close would allow full writes at the same step.